**A conversation before launching user profiles on Microsoft Foundry**

Two engineers review a plan to attribute Claude requests to end customers with user profiles. Their product runs on Claude in Microsoft Foundry.

"Start with hosting," Mara said. "Is the deployment hosted on Anthropic or on Azure?"

"On Anthropic. Does it matter?"

"It does. With an Azure-hosted deployment, we'd contact our Anthropic account team before sending any user profile IDs. The steps I'm about to list apply to deployments hosted on Anthropic."

Dev pointed at his draft. "I have the sign-up job calling `/v1/user_profiles` on Foundry."

"Foundry doesn't offer those endpoints. The profiles get created in an organization on the Claude API. Its credentials only manage profiles, and our Claude requests keep their Foundry credentials."

"So how does Foundry connect to profiles from a different organization?"

"Through a link to the organization that holds our Foundry resource. We ask the account team for it and include two things: the Azure tenant ID of the resource, and the ID of the organization creating the profiles. After that we wait until they confirm."

"Could I deploy the request change in the meantime?"

"Keep it switched off. Before the link exists, a request carrying the ID of a profile from our Claude API organization comes back as a `400`. Once they confirm, turn it on and send the ID like this."

```
anthropic-user-profile-id: uprof_011CZkZCu8hGbp5mYRQgUmz9
```

Dev reordered the plan: create profiles on the Claude API, request the link, wait for confirmation, then enable the header.